The `RefusalFallbackMiddleware` class lets the Anthropic PHP SDK handle refusal retries on providers that lack server-side fallback support for Claude. Given to the client through `requestOptions`, it retries `->beta->messages` calls on the fallback model passed to its constructor. That model must be written as the provider's own model ID. One `BetaFallbackState` per conversation is passed as well. `MantleClient` and `Foundry\Client` are exceptions, where the retry is written by hand.

```php
// Given to the client; substitute the provider's model ID
requestOptions: ['middleware' => [new RefusalFallbackMiddleware([['model' => 'claude-opus-4-8']])]]
```